**Q: If I attach a CMEK, does Access Transparency come on everywhere or just in one place?**

That depends on the product. Attaching a customer-managed encryption key (CMEK) can turn on Access Transparency, which logs views of your covered content by Anthropic personnel, with this scope:

- **Claude Platform, Claude Platform on AWS, or Claude Models on Google Cloud (Anthropic managed):** only the workspace that receives the key gets Access Transparency.
- **Claude Enterprise:** the whole organization gets it, but content in claude.ai stays outside its coverage.

One case is checked ahead of these two. An organization that offers Enterprise Frontier Safeguards to its customers and carries their traffic gets Access Transparency one workspace at a time, and attaching a key doesn't enable it across that organization.